**Q: My requests to the Claude beta Messages API run server-side tools over several turns. How can I tell how big the context got and where the tokens piled up?**

Read the `message` entries in `usage.iterations`, the per-iteration token breakdown in the `BetaUsage` object. A `message` entry represents a model sampling iteration, such as one turn of a server-side tool use loop, and has its own input and output token counts and cache statistics.

These entries serve both of your purposes. The context window size can be calculated from the last `message` entry. Reading the `message` entries one after another shows how tokens accumulated across the server-side tool use loop.